**The wait tool counts as a regular `tools` entry**

The wait tool is what Claude calls, with async tools on the Claude Messages API, when it has nothing to do or say until a result arrives. You declare it in `tools`, and that has three effects. Adding it alters `tools`, which invalidates the prompt cache. Token counting includes it. Forced tool use sees it as one of the request's tools, so `tool_choice` of `any` may select it and `tool_choice` of `tool` may name it, provided the model and thinking setting permit forcing.